Bringing fraud intelligence on emails, IP addresses and phone numbers into Claude takes a set of five tools on the Claude marketplace. Three are named for those identifiers: `score_email`, `score_ip` and `score_phone`. The remaining two are `get_product_fields_catalog` and `get_reason_codes_catalog`. All five belong to the Trustfull connector, which gives Claude access to risk signals and reason codes from the Trustfull fraud intelligence platform.